An engineering manager, Dolores, is preparing a planning slide on the Model Context Protocol (MCP). She wants to report how many major protocol change proposals are on record and whether any are still unfinished, and she has started counting by hand.

The MCP index of Specification Enhancement Proposals (SEPs) gives her the totals. It lists 46 proposals: 45 with status Final and 1 with status Accepted. Final means the SEP is finalized with its reference implementation complete. Accepted means the SEP has been accepted and is awaiting a reference implementation. The single Accepted entry is SEP-3398, "Release Cycle Updates", a Process proposal created 2026-09-17.

Dolores can also group her slide by type, because every proposal in the index is labeled as Standards Track, Extensions Track or Process.